**"At a glance" in `k12-lesson-plan-creation` math plans**

"At a glance" is the first section of a math lesson plan under the `k12-lesson-plan-creation` skill from Anthropic's k12-teacher-skills repository. It quotes the standard verbatim in a `special` callout, which is the plan's only verbatim quote; elsewhere, standards appear as a code plus a short gist. The section also carries a one-line lesson arc with minutes per phase, the materials with each item named plainly (such as "Number cards 0-20"), and the lesson's named SMPs.